Anthropic's build-connector skill, part of the Small Business plugin, ranks one mistake above all others when Claude connects an owner's software: asking the owner to paste a password. The skill labels this "The most serious failure in this skill." It gives two reasons. A password typed into a conversation is a credential sitting in a place it was never meant to be, and it usually grants far more access than the integration needs.